Keep the paused response in your own copy of the conversation, because you may need to upload it. Claude API message threads (beta) are best-effort and short-lived, so the empty-`messages` continue request that resumes a `pause_turn` stop can fail with a 404 error. Recovery is a new create request that holds the whole conversation, the paused response included. Resending everything in this way after a thread can't be continued is called a replay.